**People keep mentioning "artifacts" in Claude. What are they, exactly?**

An artifact is the work product itself. Claude makes it during the conversation, and it opens beside the chat. Several kinds come with editors of their own, such as Claude Slides for decks and Claude Docs for documents. Anything that doesn't belong to one of those kinds becomes an interactive artifact. Ask for a planner, a calculator or some other small tool, for example, and Claude builds it so that you can use it right there. On an Enterprise plan, an organization Owner chooses which kinds of artifact are turned on.